At a hospitality group, the Primary Owner of the Claude Enterprise organization has pointed staff to a shared inbox with a cryptic address for their seat questions. Front-desk managers aren't sure who reads it and hesitate to write.

Adding a name helps. Claude's internal help contact, the person or team members contact about access, seats, and features the organization manages, has a Name (optional) field alongside Email. It holds the name of a person or a team and accepts up to 100 characters, so "Guest Systems Support Team" fits easily. On Team and Enterprise plans, a Primary Owner or Owner types it in the Internal help contact section and clicks "Save changes." Members then see the name together with the email address in Settings > Account. The name can be left blank, in which case members see only the address.